**Decision guide: which custom role capability lets Claude act on a browser or computer?**

Claude Enterprise custom roles have several capabilities with similar names. Match the member's need to the right one. Each works only if the feature is enabled at the organization level and the member's role is set to "Custom."

| The member needs to | Grant |
|---|---|
| Have Claude browse web pages and act on them on their behalf through the browser extension | Claude in Chrome |
| Reach their computer's files, apps, and browser from scheduled tasks, Claude on the web, or Claude Mobile | Computer access |
| Let Claude see the screen and use apps that they allow | Computer use (beta) |
| Use Claude Cowork | Cowork |
| Run Cowork tasks on Anthropic's infrastructure rather than their own computer, so tasks keep running across desktop, web, and mobile | Cowork in the cloud |
| Use the new unified Claude experience, which combines chat and Cowork | Chat and Cowork unified |

Computer access and Computer use are the pair most easily confused. Computer access also covers chats in the unified experience that connect to a user's computer. It leaves two things untouched: sessions run from Claude Desktop on that same computer, and Claude Code remote control, which has its own capability.

Computer use (beta) applies in Chat and Cowork unified and in Claude Code, meaning the Code tab in Claude Desktop and the terminal on a Mac. It is rolling out to organizations gradually.